A scheduled read of `programs.efs` (`Programs.Efs` in C# and Go) on every customer's user profile is how a platform tracks Enterprise Frontier Safeguards (EFS) approval. Anthropic can withdraw an approval and then refuse that customer's requests in a workspace with EFS on, and regular checks reveal such a change sooner than failed requests do. Status change events allow an earlier check, but they don't cover every change, so the schedule stays in place alongside them.